A gift shop's developer hand-coded a rule: fetch the supplier whenever stock falls under a fixed number. The rule ignores how fast an item sells, so she looks for an example of a model choosing the next lookup from the data.

The sample output of Anthropic's inventory agent, a Python tool loop on the Claude API using `claude-opus-5-6`, shows interleaved thinking (reasoning again after each tool result) doing this. The MUG-7 record lists 140 units in stock and 45 sold per week. Claude works out that this covers about 3 weeks and requests supplier SUP-2. That record gives a lead time of 4 weeks, and Claude concludes the gap is about 1 week.

She should not copy those sentences into a test as expected output. The records are invented, and the thinking and answer text only illustrate the flow.